Missing items in a Claude API listing can come from reading one page and treating it as the whole collection. The Anthropic Python SDK fetches every page when the object returned by `list()` is itself iterated, and this holds for all `list()` calls. The attribute to avoid when completeness matters is `.data`, since it holds nothing beyond the current page's items.

```python
# Incomplete: stops at the current page
for batch in client.messages.batches.list(limit=20).data:
    print(batch.id)

# Complete: auto-paginates
for batch in client.messages.batches.list(limit=20):
    print(batch.id)
```